**From what I gather, the Affinity MCP server gives Claude tools for SDK docs and hints as well as for running scripts. Have I got that right?**

You have. The Affinity MCP server, which connects Claude to the Affinity by Canva desktop app, has five SDK-related tools among the eleven on its Claude marketplace listing. Two are named for SDK documentation: `list_sdk_documentation` and `read_sdk_documentation_topic`. Two are named for SDK hints: `search_sdk_hints` and `add_sdk_hint`. The fifth is `report_sdk_issue`. These sit beside the server's four script tools, among them `execute_script` and `save_script_to_library`, and its two rendering tools, `render_spread` and `render_selection`.